**I assumed I'd reuse my Anthropic API key for Claude on Google Cloud. Is that how I authenticate to list review cases there?**

The header name is the same, but the credential is different. On Google Cloud (Anthropic managed), a curl call to List Review Cases (beta compliance API) puts a Google access token in the `Authorization` header:

```bash
curl https://claude.googleapis.com/v1/projects/$ANTHROPIC_GOOGLE_CLOUD_PROJECT/locations/global/claudeOrganization/invoke/v1/compliance/review/cases \
    -H 'anthropic-version: 2026-10-21' \
    -H "Authorization: Bearer $(gcloud auth application-default print-access-token)"
```

The shell runs `gcloud auth application-default print-access-token` and inserts its output after `Bearer`. Keep that header in double quotes so the command substitution happens. `Bearer $ANTHROPIC_API_KEY` is the form for the direct Claude API at `api.anthropic.com`.